**Traces stopped arriving overnight**

On-call engineer Sofia opens her tracing tool and finds no Claude API spans since the previous evening. She has been searching collector logs to work out whether deliveries are failing.

The telemetry destination object in the Claude API (beta), which represents the registered OpenTelemetry endpoint, carries that information. Its `delivery_health.traces` object reports the most recent results of span deliveries in three fields, shown here with placeholder values:

```json
"delivery_health": {
  "traces": {
    "last_error": "last_error",
    "last_error_at": "2019-12-27T18:11:19.117Z",
    "last_success_at": "2019-12-27T18:11:19.117Z"
  }
}
```

Sofia compares `last_success_at` with `last_error_at` and reads `last_error`. She should check `state` as well, since the API disables a destination after sustained failures, or at once after a 3xx answer. Spans produced while a destination is disabled aren't delivered later.